**Q: Which settings can go in a Claude Code `--agents` JSON definition? I added `color`, got no error, and nothing happened.**

What you saw is expected. The fields `color` and `experimental` aren't accepted in `--agents` definitions, and Claude Code ignores them rather than rejecting them.

Besides `prompt`, which holds the agent's system prompt, a definition passed with `--agents` takes these frontmatter fields, the settings a file-based subagent puts in YAML:

- `description`, `model`, `effort`
- `tools`, `disallowedTools`, `permissionMode`
- `mcpServers`, `hooks`, `skills`
- `maxTurns`, `autoCompactWindow`, `initialPrompt`
- `memory`, `background`, `omitClaudeMd`, `isolation`

Subagents defined this way exist only for the session you launch and aren't saved to disk.